`https://login.microsoftonline.com/<TENANT_ID>/v2.0` is the `iss` claim value in a v2.0 token from Microsoft Entra ID. Anthropic's Workload Identity Federation requires an exact match between that claim and the issuer registered for the tenant, and any difference makes the token exchange for Claude API access fail. If the decoded `ver` claim is `1.0`, the token carries a different issuer. In either case, copy the decoded `iss` string unchanged into the federation issuer's `issuer_url`.